`ant auth logout --profile` takes a profile name, revokes that profile's tokens on the server and deletes its credential. It matters after Claude Platform Admin API work because switching back to another `ant` CLI profile leaves the admin credential on disk. Run it if your next admin session won't need that credential:

```bash
ant auth logout --profile admin
```

The environment variable changes from the sign-in affect only the shell where they ran. Close that shell, or unset `ANTHROPIC_AUTH_TOKEN` and set `ANTHROPIC_API_KEY` again if you use it.